**Q: My MCP client saves the messages from each sampling request so the conversation carries over into the next one. That's the expected behavior, right?**

No, the Model Context Protocol (MCP) specification recommends the opposite. The list of messages in a sampling request SHOULD NOT be retained between separate requests. Sampling is the feature through which an MCP server requests a language model completion via the client, and the message list that arrives with one such request belongs to that request. Drop the carry-over logic from your client.

While you are changing this code, keep in mind that Sampling is deprecated as of protocol version `2026-07-28`, and existing implementations SHOULD migrate to direct integration with LLM provider APIs.